**Marking up internal chargeback rates**

Ten is the highest markup factor that Claude Code 2.1.271 supports for internal chargeback rates. An organization that wants marked-up rates can set a value greater than 1, up to that ceiling, in either the Claude apps gateway `pricing` block or the managed setting named `modelPricing`. In both locations the field that holds the value is `multiplier`.